**Q: Copyright mode of the ip-legal infringement-triage skill: what does it check about ownership, and what comes out?**

The skill, part of the ip-legal plugin in Anthropic's claude-for-legal repository, tells Claude to ask whether the claimant is the owner or an exclusive licensee with standing. Four kinds of issue get flagged there: work-for-hire questions, joint authorship, assignments, and termination rights.

The output has four parts. It flags the copyright factors. It gives the fair-use balance with the words "the triage does not conclude." It adds threshold notes on ownership, registration and safe harbor. Finally, it routes the matter according to the enforcement posture recorded in the user's practice profile.